**Q: I copied the example webhook channel for Claude Code and curl just prints `forbidden`. Do I need an API key or token?**

No credential is involved. The example server, a TypeScript channel running on Bun (channels are in research preview), checks two request headers before forwarding anything to Claude:

```ts
const local = /^(localhost|127\.0\.0\.1)(:\d+)?$/i.test(req.headers.get('host') ?? '')
if (!local || req.headers.has('origin')) return new Response('forbidden', { status: 403 })
```

It accepts a request only when `Host` is `localhost` or `127.0.0.1` and no `Origin` header is present. That check keeps web pages on your machine from reaching the port. Send the request to `localhost` on the port you configured and leave `Origin` off, as in `curl -X POST localhost:8788 -d "test"`.